An HVAC contractor has approved two customer emails along with his social posts and expects them to be queued in the same way. They will not be. The social-content-engine skill in Anthropic's Small Business plugin never stages email copy, on either the HubSpot path or the CSV path. Claude is told to present the approved subject, preheader and body inline in the conversation, grouped by send date, for the owner to paste into whatever he sends from. The grouping looks like this:

```
Jul 11 — "Your service plan renews Aug 1"
Aug 5  — "Two tune-up slots left this month"
```

Nothing further is part of the handoff. The skill tells Claude not to offer to send the email and not to build a Canva design for it, so the contractor sends both messages himself.